A content architect is restructuring a recipe site built on Contentful. She needs a new kind of page, wants to drop an obsolete one, and has some fields to take out of use. Her question is whether an AI agent can touch the structure as well as the text.

The tool list for the Contentful MCP plugin in the Claude marketplace includes four that act on content types and their fields: create_content_type, delete_content_type, delete_content_type_field and disable_content_type_field. Deleting a field and disabling a field are listed as separate tools.

In the Contentful Remote MCP App, individual tools are toggled on or off, so a space admin could enable disable_content_type_field while leaving delete_content_type_field off. The app must be installed in the environment before the Remote MCP server can be used there.